Last week a small grant-writing nonprofit canceled its Claude Team plan, and the current billing cycle still has time left to run. Three people remain on the account. Now a deadline has moved up, and Aisha, the director, wants to bring in three volunteers without making anyone share a login.

She can add two of them. After a Claude Team plan is canceled, an organization with fewer than five current members can still add members up to a total of five until the end of the billing cycle. Three existing members plus two volunteers reaches that limit. The third volunteer would be a sixth member, and all other membership changes after cancellation require resubscribing. Aisha can either work with five members until access ends with the billing cycle or resubscribe to the Team plan to go further.